**`sendCommand()` and `onCommandReceived` in the Zoom Video SDK for Linux**

`sendCommand()` is the method that sends a custom message over the Zoom Video SDK command channel, which a sender obtains by calling `getCmdChannel()`. Its first argument picks the audience: `nullptr` broadcasts to all participants, and a user object targets that one user. The receiving side is notified through the `onCommandReceived(sender, command)` callback. The partner-built Zoom plugin's Linux example in Anthropic's knowledge-work-plugins repository sketches the flow this way:

```
Sender:
  getCmdChannel() -> sendCommand(nullptr, msg) [broadcast]
  getCmdChannel() -> sendCommand(user, msg)    [targeted]

Receiver:
  onCommandReceived(sender, command) callback
```